**Building a React Native app that uses the Claude API**

A developer writing a React Native app in TypeScript or JavaScript might expect Anthropic's client library for those languages to run inside the app. Sharing a language is not enough, because support depends on the runtime, and React Native is currently an unsupported one. The library with this limitation is `@anthropic-ai/sdk`, the Anthropic SDK for TypeScript, whose target is server-side code.